**Q: We have a BAA with Anthropic and we're on Legacy ZDR. Can I just tell our account team that the current org has no PHI and turn on EFS there?**

Don't do that. A company holding both a Business Associate Agreement (BAA) with Anthropic and Legacy Zero Data Retention (ZDR) should use Enterprise Frontier Safeguards (EFS) in a new organization on Claude Platform. It should not confirm that its current organization is free of protected health information (PHI). That applies to both routes: making the confirmation in the Verification Portal and making it through your account team. Going through the account team is not a workaround.